`POST /v1/messages` on the Claude API changed its response shape on September 23, 2026: every response began including the `diagnostics` field, which is part of cache diagnostics. If the request had no `diagnostics` object, the field came back empty:

```json
"diagnostics": null
```

The behavior arrived in two steps. On September 18, 2026, it applied first to requests that sent the `cache-diagnosis-2026-04-07` beta header. Before then, those responses omitted the field when the request lacked the object.